**Q: I always assumed hosted agents think for a set number of tokens on each step. Is that how Claude Managed Agents works with Claude Opus 5.5?**

That assumption holds only for the Claude 4.5 models. With Claude Opus 5.5, Claude Managed Agents uses adaptive thinking, in which Claude determines whether to think and how much. The same goes for every other model outside the 4.5 group.

The exception covers models such as Claude Opus 4.5 and Claude Haiku 4.5. Managed Agents runs those with extended thinking, where Claude thinks against a token budget, and that budget is fixed and can't be changed. In both cases Managed Agents sets the configuration for you, so the model that the agent runs on decides which kind of thinking it gets.